After every answer, a knitting pattern finder runs a script that deletes links to sites its editor dislikes. Claude has already read those pages by then, so their content still shapes the reply. The app calls Claude through the Messages API with the `web_search` and `web_fetch` tools.

Web domain restrictions limit the tools themselves. In the Messages API, the developer sets one of two fields directly on the `web_search` or `web_fetch` tool in the request:

- `allowed_domains` names the only hosts that the tool can reach.
- `blocked_domains` names hosts that the tool can never reach.

For this app, `blocked_domains` suits a few unwanted sites, while `allowed_domains` suits a fixed set of favorite yarn and pattern publishers. The feature is Available in the Messages API for all models, and no beta header is listed as required for it there.